**I'm building a research agent and considering alphaXiv from the Claude marketplace. My understanding is that it only matches keywords, so I'd need a separate tool for embedding search. Is that right?**

No, alphaXiv is not limited to keywords. Its Claude marketplace listing describes "Fast retrieval (both keyword and embedding search) tools across the millions of papers in the arXiv corpus," so both kinds of search come from the same listing. Among the tools it names are `embedding_similarity_search` and `full_text_papers_search`. The stated scope is the arXiv corpus, which the listing puts at millions of papers, and the stated purpose fits your project: the listing says alphaXiv is there to "give your agent context on the latest research papers."